**Ad Library by Markifact: An Overview**

Ad Library by Markifact is a plugin listed in the Claude marketplace. Markifact made it, and its purpose is to let a person search the Meta Ad Library and other ad libraries without leaving Claude. An ad library, in this context, is a public, searchable collection of ads from an advertising platform.

Markifact's listing attributes the work to what it calls the Ad Library MCP, and it describes three activities. The first is finding competitors' ads across five platforms: Facebook, Instagram, Google, TikTok and LinkedIn. The second is pulling details from those ads, namely their copy (the written text), their creatives and their dates. The third is comparing the messaging and offers that the ads contain. These are Markifact's own descriptions of what the plugin does.

On setup, the listing makes one short statement: "No ad account connection needed." A user therefore does not have to link an advertising account in order to use the plugin, according to Markifact.

The marketplace files the plugin under two categories, Marketing and Websites. It also shows a developer tier, which for this plugin is Verified. The marketplace explains that Verified plugins come from developers whose identity Anthropic has verified, so the label is a statement about the identity of the developer, Markifact.